Omitting a single field is the documented fix for one kind of 400 on Claude Models on Google Cloud (Anthropic managed). The platform lists fine-grained tool streaming as supported, so an application can try it there, and code that does should be ready to resend without the setting if the API refuses it. The field to drop after such an error is `eager_input_streaming`.